**What tool search reads when it matches a query**

Tool search in Claude Code finds deferred Model Context Protocol (MCP) tools by matching Claude's query against tool descriptions. For that match it reads only the portion inside the shorter of the two description limits, which defaults to 4,096 characters (2,048 before v2.1.296). A tool loaded this way can show Claude up to 16,384 characters by default, but authors should still put the words Claude would search for near the beginning.